An operations manager at a shipping company is reviewing what Claude can reach from her team's Slack channels. She fetches one of the organization's access packages and finds that the response says nothing about which tools, code or websites it opens up.

In the Claude Tag beta organization API, such a package is a Bundle, and Get Bundle returns the Bundle without what it grants:

```
GET /v1/organizations/claude_tag/bundles/{bundle_id}
```

Each kind of grant has its own endpoint, so her review needs four more requests. Get Bundle Plugins returns the Plugins, Get Bundle Repositories the repositories, List Bundle Credentials the credentials (without any secret), and List Bundle Domains the domains.

```
GET /v1/organizations/claude_tag/bundles/{bundle_id}/plugins
GET /v1/organizations/claude_tag/bundles/{bundle_id}/repositories
GET /v1/organizations/claude_tag/bundles/{bundle_id}/credentials
GET /v1/organizations/claude_tag/bundles/{bundle_id}/domains
```